**New to Claude in Microsoft Foundry. What's the counterpart of the Claude API's US inference setting there, and is it free?**

The counterpart is a deployment type. Deployments hosted on Azure can use US Data Zone Standard, which keeps inference within the United States. It is equivalent to setting `inference_geo: "us"` on the Claude API.

It isn't free. US Data Zone Standard carries the same 1.1x pricing multiplier as that Claude API setting, which raises input tokens, output tokens, cache writes and cache reads for Claude 4.6 and later models. In Foundry, the multiplier is tied to deployments that use the US Data Zone Standard type, so check the deployment type when estimating costs.